If you look for Claude's thinking blocks or for images in an exported cloud session and find none, that is expected, because both are excluded. Some messages delivered to Claude may be absent as well, and an entry marked `user` may have a non-human origin. These limits apply to the transcripts that the Claude Enterprise Compliance API serves from its remote session messages endpoint, so review tooling should not treat `role: "user"` as proof of a human author.